Anika updated the coding rules in `CLAUDE.md` on the branch a helper agent was working on, and the helper ignored them. She suspected a typo in the file, but the cause was where Claude Code gets a subagent's instructions.

A subagent running in its own git worktree, a separate working directory with its own branch, takes the instruction files it starts with from the main conversation. It does not take them from its worktree. When that worktree sits in the default location under `.claude/worktrees/`, the subagent also skips the `CLAUDE.md` file and the `.claude/rules/` directory at the worktree's root as it reads files there, even when those differ on the worktree's branch.

For the subagent to start with Anika's new rules, they need to be in the instruction files that her main conversation has.